An embedded engineer wants to condense a long Claude Code conversation while making sure the pin assignments she settled on get attention. Last time she pressed a number key in the menu, and the summary started before she could say anything.

Claude Code's rewind menu accepts instructions for a summary if she uses the arrow keys:

1. Run `/rewind` and select a prompt.
2. Highlight a **Summarize** option, either **Summarize from here** or **Summarize up to here**, with the arrow keys.
3. Type instructions, such as "focus on the pin assignments", where the row reads **add context (optional)**.
4. Press `Enter`.

What she saw before is the expected shortcut. Selecting the option with its number key summarizes immediately, without instructions.